For Claude models that require 30-day data retention, the default choice in the Claude Console is the card labeled **Anthropic managed**. A workspace on this card has its data kept in storage operated by Anthropic, not in a bucket in the customer's own cloud account. The term for that storage is Anthropic-managed storage, and it contrasts with the customer-owned storage that Enterprise Frontier Safeguards (EFS, in beta) requires.